**The HIPAA configured label is missing in Claude Desktop**

The **HIPAA configured** label appears in Claude Desktop's account menu when a Claude Enterprise organization has the HIPAA configuration. Members who have unified Claude see it only there. If it seems to be missing, restart Claude Desktop and open the account menu. When the label still doesn't show, check two causes in order:

1. Confirm the member is signed in with their work account and, if several organizations are listed, has the Claude Enterprise organization selected.
2. Ask the Primary Owner to check **Organization settings > Data and privacy**, because the configuration may not be applied yet.